Retry handling in an eval runner is something the `/claude-api hillclimb` flow checks before tuning a Claude-powered app. If the runner retries failed cases, a case has several attempts, and the developer needs to establish which attempt supplies the grade, the transcript and the usage (token counts) stored in the results. Cost accounting gets its own requirement: retry attempts have to appear in it and must not be silently absorbed.